`<use_interesting_themes>`, a prompt block of `FRONTEND_AESTHETICS_GUIDE.md` in Anthropic's archived `riv2025-long-horizon-coding-agent-demo` repository, ends with an implementation approach in three points. Claude is to select a primary theme that defines the core color palette. It then applies that theme through backgrounds, borders, shadows and gradients. The last point reads: "Commit to bold choices rather than safe, muted palettes".